**Q: How do I get text out of Claude Code? Sometimes I want one snippet, and sometimes I want the whole chat to send to a colleague.**

Those are two separate commands. For the snippet, use `/copy`. It copies Claude's last response to your clipboard, or a selected code block if that is all you want.

For the whole chat, use `/export`. It saves the current conversation, and it can send it either to a file or to the clipboard.

The difference is scope and destination: `/copy` handles the latest response or a code block and goes to the clipboard, while `/export` handles the current conversation and also offers a file. To share a full debugging exchange with your colleague, `/export` is the one to run.